A newsroom's research tool runs on the Claude API, and an operations engineer notices that the bucket receiving its safety data is filling with unreadable objects. She considers tidying them into folders and storing application logs alongside them.

That bucket is customer-owned storage for Enterprise Frontier Safeguards (EFS, in beta), and owning it doesn't make it general-purpose space. One change is permitted: writing the team's response files, and only if the bucket receives Safety Cases, which people at the organization review. Nothing else should be written there, and the remaining contents must stay as they are.

The objects she can't read are expected. Sealed Safety Data consists of prompts, responses, and model reasoning encrypted in Anthropic's format, and her team can't read it even in its own bucket. She should leave those objects untouched and send the application logs elsewhere.